**Get Service Account with curl**

Get Service Account, a beta Claude API endpoint that retrieves one service account by ID, can be called with curl in this pattern:

```bash
curl https://api.anthropic.com/v1/organizations/service_accounts/$SERVICE_ACCOUNT_ID \
    -H 'anthropic-version: 2026-10-21' \
    -H "Authorization: Bearer $ANTHROPIC_API_KEY"
```

`$SERVICE_ACCOUNT_ID` holds the `svac_...` ID. Despite its name, the variable `$ANTHROPIC_API_KEY` must contain an OAuth access token with the `org:admin` scope here, because the endpoint does not accept Admin API keys.